Before looking at endpoints or scopes, a developer debugging a Zoom token error needs to know two things. One is whether the app is a Server-to-Server (S2S) OAuth app, a General App using User OAuth, a Chatbot, a Meeting SDK app or a Video SDK app. The other is whether the failing call carries a user OAuth access token, an S2S OAuth access token, a bot token or an SDK JWT (JSON Web Token). The partner-built Zoom plugin for Claude makes this identification the opening triage step of its Token and Scope Troubleshooting guide.